Before the festival season starts, an events company wants its lineup assistant to check venue pages and band announcements online. The assistant runs on a self-hosted Claude Managed Agents server, where the `web_search` and `web_fetch` tools start out off.

Turning them on takes a few steps in order. First, the engineer checks that the inference provider supports the web tools that the assistant needs. If requests pass through a model gateway, its owner confirms that it forwards both tool definitions unchanged to a provider that runs them; a rejection makes every turn fail for agents with the default toolset. Next, the engineer edits the YAML settings file:

```yaml
web_tools:
  enabled: true
```

The last step is to apply the change. From then on, search queries and fetched URLs can carry session text to the provider's search service and to the sites that the assistant reads.